`parsedOutput()` on a message in the Claude PHP SDK has more than one possible return value for structured outputs (JSON responses that follow a schema). On success it gives the instance of your model class, meaning the class named in `outputConfig`. If parsing fails, it gives `null` or an error array. Narrow the result with `instanceof` before accessing any field; `ContactInfo` is the model class here.

```php
$contact = $message->parsedOutput();
if ($contact instanceof ContactInfo) {
    var_dump($contact);
}
```